Exporting data manually from Google Search Console yields one CSV per dimension by default, according to Anthropic's Austin Lau. For his reporting he gets a single sheet instead, with queries, countries and pages pulled and reconciled together. The tool doing the pulling and reconciling is Claude Cowork, which he has connected to Google Search Console.